**Replying to a "Heads up" line**

While tuning a reporting query in Claude Code, Arjun sees a "Heads up" line above his input about something he already understands. Beneath it are these choices:

```text
  1: Learn more   2: Knew this already   0: Dismiss
```

He starts typing "yes, I know", which isn't how the note is answered. The note comes from the "You should know" mod, a built-in plugin that is off by default and requires Claude Code v2.1.287 or later. To answer, he types only the digit shown beside his choice into an empty prompt input.

**Knew this already** closes the note and marks the topic as known, while **Dismiss** just closes it. **Learn more** opens a short explanation under the note. Arjun clears what he typed and enters `2`.